If one of your Claude Managed Agents sessions needs an agent that stays responsive during long tool calls, you opt in as that session is created. The choice is made per session, so each session that needs the behavior asks for it in its own creation request. Send the beta header `managed-agents-2026-04-01`, use one of the select models that support this beta feature, and include this field:

```json
"async_tools": {"type": "enabled"}
```

That parameter, `async_tools`, is what turns on async tools.